# Decision guide: which Claude Fable 5.2 migration checks apply to you

Moving from Claude Fable 5.1 to Claude Fable 5.2 comes with a five-item review once the model ID is updated: history editing, model switches, computer use, the advisor model, and evals. Four of them depend on how your application is built, and the questions below sort them out.

**Who builds your requests?** When Claude Code, claude.ai, Claude Managed Agents, or the Claude Agent SDK does it, the prefix check change doesn't affect you. When your code builds `messages`, run the migration guide's prefix check test. That check looks for changes ahead of a thinking block, and failing it on Claude Fable 5.2 produces a 400 error.

**Can a conversation land on a different model midway?** Routers and fallbacks do this. Since most models can't read the thinking blocks Claude Fable 5.2 produces, find out for each switch whether the reasoning carries over.

**Do you declare `computer_20251124`?** Outside Amazon Bedrock, Claude Fable 5.2 returns a 400 for it, and the fix is to move to `computer_toolset_20260801`.

**Do you use the advisor tool with Claude Fable 5.2 as executor?** Then only two values fit the advisor's `model`: `claude-fable-5-2` and `claude-mythos-5-2`.

The eval item has no condition attached. Even if none of the first four apply, rerun your evals on Claude Fable 5.2 with an effort sweep, comparing levels of thinking depth from a starting point of `high`, the model's default.